Leila manages content for a travel magazine and has only a rough idea for an AI helper. She is unsure how to describe it to a setup tool. The `/new-sdk-app` command, part of the agent-sdk-dev plugin in Anthropic's claude-plugins-official repository, gives examples when it asks what kind of Claude Agent SDK application she is building. A coding agent covers SRE, security review or code review. A business agent covers customer support or content creation. A custom agent is one whose use case she describes herself.

The next question concerns the starting point, with three choices: a minimal 'Hello World' example, a basic agent with common features, or a specific example based on her use case. Leila could answer business agent for content creation, then ask for the specific example.